The litigation-legal customize skill, part of Anthropic's claude-for-legal repository, treats five fields as belonging to a shared profile: company name, industry, jurisdictions, practice setting and stage. Claude is told to write changes to them in the shared file:

```
~/.claude/plugins/config/claude-for-legal/company-profile.md
```

It also tells the user: "This change affects all 12 plugins — any plugin that reads your jurisdiction footprint now sees [new value]."